**Q: Can I cap how much content ends up in each span exported to my OpenTelemetry collector from the Claude API? What happens to anything longer?**

Yes, with `traces.max_content_bytes` on the telemetry destination (Claude API, beta). It is an int32 giving the most bytes of content that a single exported span can hold. Content means model prompts and responses, plus tool inputs and outputs. Anything longer is shortened to that size by the API before the span is delivered.

A `null` value means you set no bound of your own, so only the API's maximum applies. When creating a destination you can choose a value from 1 up to that maximum. The cap takes effect only when `traces.content_mode` is `content`.